**New to this: after a Claude call returns, where in the response does it say fast or standard?**

Look inside `usage`, the object that also holds the token counts. A Claude Messages API response carries a `speed` field there with one of two values, `"fast"` or `"standard"`:

```json
"usage": {
  "input_tokens": 8,
  "output_tokens": 12,
  "speed": "fast"
}
```

With the Anthropic Python SDK, it is an attribute on the response:

```python
client = anthropic.Anthropic()

response = client.messages.create(
    model="claude-opus-5-5",
    max_tokens=1024,
    speed="fast",
    messages=[{"role": "user", "content": "Name three sorting algorithms"}],
)

print(response.usage.speed)  # "fast" or "standard"
```

That field describes a single request. When you want fast mode usage and costs totaled for your whole organization, use the Usage and Cost Analytics API.